Context from across a company's software stack reaches Claude through connections to the tools the company uses, and Anthropic names Gmail, Google Drive and Slack among them. A second form of integration puts Claude where employees work: directly inside Microsoft 365, or with Google Chrome. These are the ways Anthropic says an enterprise can tailor Claude to its business.